# Questions and Answers on the Style Rules Inside Anthropic's Example Skills

Skills are custom instructions that extend Claude's capabilities for specific tasks. These answers cover style rules in three examples from Anthropic's November 19, 2025 article "How to create Skills: Key steps, limitations, and examples".

**What style does the DOCX skill ask for in generated code?**
Concision. When Claude generates code for DOCX operations, the skill tells it to leave out unnecessary print statements, redundant operations and verbose variable names.

**What does `frontend-design` ask for?**
It asks for real working code, written with exceptional attention to aesthetic details and creative choices. The aim is distinctive, production-grade frontend interfaces free of generic "AI slop" aesthetics. By its description, it is meant for requests to build web components, pages or applications.

**Which fonts does `brand-guidelines` use, and must they be installed?**
Lora is the body font, and Poppins is applied to headings of 24pt and larger. Installation is not required, because Georgia replaces Lora and Arial replaces Poppins automatically when the fonts are unavailable. The skill notes that results are best with both fonts pre-installed.

**How does `brand-guidelines` color shapes that are not text?**
It cycles through three accent colors: the primary accent Orange (`#d97757`), the secondary accent Blue (`#6a9bcc`) and the tertiary accent Green (`#788c5d`).

**How is text colored?**
The `brand-guidelines` skill picks text color based on the background, while keeping the text's hierarchy and formatting intact.

**By what mechanism do the brand colors get applied?**
They are applied as RGB values, chosen for precise brand matching, through python-pptx's `RGBColor` class.